The fresh-context evaluator in anthropics/cwc-long-running-agents is a separate subagent defined in `agents/evaluator.md`. It has no Write/Edit tools, and it grades the work from a context window that never saw the build. No hook enforces it; the developer or a wrapper script invokes it, for example:

```bash
claude --agent evaluator -p "<review prompt>"
```

The Agent SDK equivalent that the repo lists is the `evaluator_optimizer.ipynb` notebook in the claude-cookbooks repo.